**Q: We use prompt caching with the 5-minute cache. After a really long generation paused and we resumed it, we got billed for a cache write again. Bug?**

That can be expected behavior. A 5-minute cache can expire while a long response is being generated. With Resumable Messages (beta on the Claude API), the resuming request that continues the turn then writes the prompt to the cache again.

More generally, when you combine prompt caching with Resumable Messages, complete blocks up to a cache breakpoint count as cache writes or cache reads. The incomplete block, the one left unfinished when the turn stopped, counts toward `input_tokens`. For responses long enough to outlast the 5-minute cache, allow for a repeat cache write in your cost estimate.